# Odd-looking addresses and an allow-list

Testing a museum's exhibit-research agent turns up awkward inputs: addresses with backslashes, with no scheme, on subdomains, or starting with `file:`.

The example check for the browser toolset's URL policy (Claude's browser use tool; beta in the Anthropic Python and TypeScript SDKs) handles each. It permits `about:blank`, prepends `https://` when no scheme is present, turns `\` into `/` as a browser does in web URLs, and rejects anything unparseable. What remains must be `http` or `https` on an allowed host or one of its subdomains. The scheme test matters because the SDK doesn't check schemes. This is an example, not a production policy.

```python
import re
from urllib.parse import urlsplit

ALLOWED_HOSTS = ("example.com", "iana.org")
SCHEME_PREFIX = re.compile(r"[a-z][a-z0-9+.-]*:", re.IGNORECASE)

def is_allowed(url: str) -> bool:
    if url.lower() == "about:blank":
        return True
    with_scheme = url if SCHEME_PREFIX.match(url) else f"https://{url}"
    try:
        parts = urlsplit(with_scheme.replace("\\", "/"))
    except ValueError:
        return False
    host = parts.hostname or ""
    listed = any(host == name or host.endswith(f".{name}") for name in ALLOWED_HOSTS)
    return parts.scheme in ("http", "https") and listed
```